Two chores disappear when Claude Enterprise spend limit calls go through an Anthropic SDK or the `ant` CLI: adding `anthropic-version`, and fetching the next page while results are read. Because paging continues automatically, `limit` only sizes each page and the full result can be longer. The Spend Limits API is found in the beta organization namespace: `ant beta:organization:spend-limits` on the command line, `client.Beta.Organization.SpendLimits` for C# and Go, `client.beta.organization.spendLimits` for TypeScript and `client.beta.organization.spend_limits` for Python.